An observing planner for amateur astronomers drafts nightly target lists with Claude Mythos 5.2, and its developer wants to pick where that processing happens. Three hosting options are on the whiteboard.

Data residency, controlled by the `inference_geo` parameter, supports Claude Mythos 5.2, Mythos 5.1 and Mythos 5 on two of them. The Claude API lists these models for both the Messages API and Claude Managed Agents. Claude Models on Google Cloud (Anthropic managed) lists them for the Messages API; there, neither workspace geo (where data is stored at rest) nor the workspace's inference geo settings can be configured. Claude Platform on AWS has no Mythos model on its data residency list.

If the planner later grows an agent, the Claude API is the platform that covers Mythos 5.2 for both kinds of call.